Members, projects, API keys, and billing stay apart when one customer runs several claude.ai and Claude Console organizations, yet those organizations can draw on the same identity, SSO, and SCIM setup. That arrangement comes from linking them under a Claude Enterprise parent organization, and it suits a split such as staging versus production. One key is enough to see the whole set, using List organizations in the Compliance API.